A backend developer at a property-management startup wrote his own checker for tool definitions before they go to Claude. It rejects any field beyond the required ones, and teammates complain that it blocks valid requests.

His checker needs the optional fields of the Claude API's beta Messages endpoint (POST `/v1/messages`). The computer use definitions `computer_20241022` and `computer_20250124` and the memory tool definition `memory_20250818` each accept these four:

- `cache_control` is an ephemeral cache control object (`BetaCacheControlEphemeral`) or null.
- `defer_loading` is a boolean.
- `input_examples` is an array of maps.
- `strict` is a boolean.

None of the four is required. The three definitions also accept an optional `allowed_callers` array, and the two computer use versions accept `display_number`. This definition should pass his checker:

```json
{
  "type": "memory_20250818",
  "name": "memory",
  "cache_control": null,
  "defer_loading": false,
  "strict": true
}
```